The Sales plugin for Claude adds ready-made skills for call prep, call summaries, pipeline reviews, and forecasts. A skill is a saved set of instructions for one task, and two of the plugin's skills are `/call-prep` and `/call-summary`. The plugin can also be customized so that its skills follow a particular team's process.